An agent meant only to read a memory store could end up able to write to it, or the reverse, after self-hosted Claude Managed Agents moves beyond 0.16.0. The request succeeds, so nothing draws attention to the flip. It happens to clients that express the permission as a number, since the numbers exchanged meanings in releases after 0.16.0. Spelling out the permission avoids this: put `read_only` or `read_write` in the store's `access` field.